A product manager at a tutoring company is planning an app that embeds Zoom meetings. She wants to know whether the app can tell if Zoom's built-in AI assistant is switched on during a lesson, and what it can do there.

The partner-built Zoom plugin for Claude, in Anthropic's knowledge-work-plugins repository, answers this in its reference "AI Companion in Meeting SDK". According to that reference, the Zoom Meeting SDK provides `InMeetingAICompanionController` to manage AI Companion features within embedded meetings. The controller lets an app check AI Companion's status and see which features are available.

On Android, with the controller held in `aiController`, the two checks look like this:

```java
boolean isEnabled = aiController.isAICompanionEnabled();
List<AICompanionFeature> features = aiController.getAvailableFeatures();
```

The same reference lists the access as read-only: an app cannot enable or disable features through the SDK, and the features depend on account and meeting settings.